**Q: I already use green for another Gmail label, so the 'finance' one blends in. Where does the Accounting Email Listener (claude-agent-sdk-demos, email-agent) set that color?**

Look in the `create_or_get_label()` method of the Python listener. The 'finance' label's colors are defined there as hex values:

```python
'color': {
    'backgroundColor': '#16a765',  # Change hex color
    'textColor': '#ffffff'
}
```

The green comes from `backgroundColor`, set to `#16a765`, while `textColor` is `#ffffff`. To get a different color, edit the hex value of `backgroundColor` in that method.